**MCP `list_changed` notifications in Claude Code 2.1.0**

`list_changed` notifications from MCP servers became supported in Claude Code 2.1.0, a release of Anthropic's agentic coding tool. An MCP server makes tools, prompts and resources available to Claude Code. With these notifications, a server can dynamically update all three of those offerings without requiring a reconnection.